An on-call engineer, Dmitri, sees a spike of failed tool calls on his Claude Code dashboard. The events say `ShellError` and `Error:ENOENT`, but he can't find the actual message explaining what broke.

That is the default shape of Claude Code's OpenTelemetry `claude_code.tool_result` event. When a tool fails, the event reports a category string in `error_type`, for example `"Error:ENOENT"` or `"ShellError"`. The complete message goes in a separate `error` attribute, and Claude Code includes it only when tool details logging is switched on:

```bash
export CLAUDE_CODE_ENABLE_TELEMETRY=1
export OTEL_LOGS_EXPORTER=otlp
export OTEL_LOG_TOOL_DETAILS=1
claude
```

With that variable set, Dmitri can keep counting failures by `error_type` and read `error` on individual events to see the full text of each failure.